Kenji writes Android apps and wants to try a small server that gives Claude weather tools, but he has never started a standalone Kotlin project from an empty folder. The Model Context Protocol (MCP) "Build an MCP server" tutorial for Kotlin starts there, with JDK 17 or higher and `gradle` installed.

On macOS or Linux he runs:

```bash
mkdir weather
cd weather
gradle init
```

On Windows, the first command is different:

```powershell
md weather
cd weather
gradle init
```

After `gradle init` starts, Kenji selects **Application** as the project type and **Kotlin** as the programming language. If he prefers an IDE to the terminal, he can create the Kotlin application with the IntelliJ IDEA project wizard instead. Once the project exists, the next step is to replace the contents of `build.gradle.kts` with the MCP server's build configuration.